**Worked Example: Building a Product-Listing Scraper with Bright Data in Claude Code**

Suppose a developer wants a scraper for the product listings on a website and is working with the Bright Data plugin. This plugin, found in the Claude marketplace, connects Claude Code to Bright Data's web infrastructure for scraping, Google search, structured data extraction and MCP tools.

**Starting the builder.** The developer types a prompt suggested in the plugin's listing:

```
Build me a scraper for product listings on this site
```

That request launches the guided scraper builder skill.

**Following the workflow.** The skill walks the developer through a 6-phase workflow meant to produce production-ready scrapers. The listing traces it from requirements gathering and site reconnaissance through to selector extraction, pagination handling and final assembly.

**Drawing on references.** The plugin also has background skills that hold best-practice references for Bright Data's Web Unlocker, SERP API, Web Scraper API, Browser API and Python SDK. Per the listing, this material helps the agent write integration code that is correct and efficient.

**Changing the goal.** If the developer instead faces a complex data collection workflow, a different prompt applies:

```
Use Bright Data MCP to search and scrape results about renewable energy
```

A request in this form orchestrates the plugin's full suite of 60+ MCP tools, whereas the "Build me a scraper" prompt opens the guided builder.